A technical writer has Claude drafting a long migration guide in a Slack thread and is about to leave for the afternoon. He assumes the half-finished file will be waiting tomorrow, since the conversation will still be there.

In Claude Tag, that assumption is only partly safe. The Slack thread is durable, but the isolated workspace behind it is not. Anything Claude posts to the thread or pushes to a branch survives idle recycling of that workspace, while files that exist only in the workspace don't. Before stepping away, he can preserve the work in progress with a reply in the thread:

```text
Post the draft to the thread, or commit and push what you have, then keep going.
```

Either route puts the draft somewhere that lasts, and the final clause tells Claude to continue the task afterward.